Before a SPIFFE client library can request a JWT-SVID, the short-lived token used for Workload Identity Federation to the Claude API, it needs the address of the Idira Secure Workload Access (SWA) Agent. That address is sensitive: a process able to fetch the workload's token can act as the workload on the Claude API, so few processes should have access to the socket. VMs and bare-metal hosts use `unix:///run/swa-agent/api.sock`. Kubernetes pods use a different path, shown here in the variable that carries it, `SPIFFE_ENDPOINT_SOCKET`:

```bash
export SPIFFE_ENDPOINT_SOCKET="unix:///tmp/swa-agent/public/api.sock"
```